Replay Theater is a Claude Code mod, meaning a plugin with a hooks module that can change what Claude Code does and draw its own UI. It lives in the `claude-code/mods/replay-theater` folder of the anthropics/claude-code-playground GitHub repository. With it, a user steps through the file edits Claude made in the last turn, one diff at a time. The repository shares it as an example of a mod that records tool calls without changing them and then offers a pane with buttons for reviewing them. It is shared as-is and is not an official Anthropic product.